Console sign-in for Claude for Microsoft 365 calls for a member credential that depends on the provider:

- **Gateway**: a gateway token
- **Foundry**: a Foundry API key
- **Vertex AI**: a Google client ID and secret
- **Bedrock**: no credential

Where Microsoft sign-in, which uses the work account signed in to Office, is set up and available, members need no token or key. The add-in can't use Claude Desktop's other sign-ins or its helper script.